Inspectability is one of the qualities that make an eval a good target for hill-climbing, the loop of editing a Claude-powered app and re-scoring it. An eval has it when the reason a variant won can be seen, for example in a tool-call trace or in an artifact that the variant wrote and later reused. Given a choice, prefer such an eval to one that yields only a black-box score delta. That kind of delta cannot be attributed to a cause, and it may not generalize.